**Letting an agent act by itself inside a spreadsheet-cleanup service**

A bookkeeping startup wants Claude to tidy messy expense exports: open the files, fix them and save them, without the app scripting each step. The team also wants to decide up front what Claude may touch.

Claude Managed Agents (beta) fits this job. It ships built-in tools that Claude uses autonomously within a session, so Claude reads and rewrites files itself. The developer chooses the available tools in the agent configuration, through the `tools` array passed when the agent is created. In the Python SDK:

```python
agent = client.beta.agents.create(
    name="Expense Cleaner",
    model="claude-opus-5-6",
    tools=[
        {
            "type": "agent_toolset_20260401",
            "configs": [
                {"name": "web_fetch", "enabled": False},
            ],
        },
    ],
)
```

This expense agent gets the built-in toolset with `web_fetch`, the URL-fetching tool, switched off.